**Q: We've got a gateway sitting in front of our MCP servers, and I'd really rather not have it parse every JSON payload just to decide where traffic goes. Is there any way around that?**

Yes, if you use the Streamable HTTP transport. In revision 2026-07-28 of the Model Context Protocol (MCP), Streamable HTTP mirrors selected fields from the message body into HTTP headers, and the stated purpose is to let intermediaries like your gateway route and inspect requests without parsing the body. Two limits apply. Only selected fields are mirrored, so the headers are not a full copy of the message. The headers are also not authoritative: the body remains the source of truth, and the binding defines how a mismatch between header and body is rejected.